**Q: My understanding is that the Tahoe Lead Removal Project used Claude for permitting work involving seven separate agencies. Is that right?**

Yes. Anthropic's case study reports that the Tahoe Lead Removal Project used Claude to generate environmental reports that were used in the permitting process across seven regulatory agencies. Claude also helped synthesize the requirements of those seven agencies into comprehensive permit applications, which demonstrated that removing the lead cables from Lake Tahoe was feasible. Project organizer Evan Dreyer put it this way: "Claude helped us decode bureaucracy across 7 agencies, lawsuits, and environmental reports."